The response format in `moderate_message(message, unsafe_categories)`, Anthropic's Python example of binary content moderation with the Claude API, is a single JSON object and nothing else. The closing part of its f-string prompt reads:

```
Respond with ONLY a JSON object, using the format below:
{{
"violation": <Boolean field denoting whether the message should be moderated>,
"categories": [Comma-separated list of violated categories],
"explanation": [Optional. Only include if there is a violation.]
}}
Do not include markdown formatting or code fences in your response.
```

Here `"violation"` carries the true-or-false decision, `"categories"` lists the unsafe categories that were violated, and `"explanation"` is reserved for messages that contain a violation.